Which actions did the agent attempt but not get to carry out? A PHP developer at a campground booking site wants a weekly count. She has been searching the agent's prose for words like "unable".

Claude Managed Agents (beta) records this in a field. `evaluated_permission` shows tool calls that the server denied or paused, and it appears on three event types:

- `agent.tool_use`
- `agent.mcp_tool_use`
- `agent.custom_tool_use`

In PHP, as in Java, the field is `evaluatedPermission`; in C# and Go it is `EvaluatedPermission`. Her report reads it from each session's events. If the booking site uses a multiagent session, she must also list each thread's events.